Download Plugin Version Archive, the Plugins API endpoint that returns a plugin version's `.zip` file to Claude Enterprise organizations, accepts two kinds of credential. One is an Admin API key that holds either the `read:plugins` scope or the `read:org_audit` scope. The other is a Compliance Access Key with the `read:compliance_org_data` scope. That last scope has a condition attached: the endpoint honors it only while the Compliance API is enabled.